An engineer joins a company that makes a shared calendar for amateur sports leagues and inherits an unfinished task: get the company's connector reviewed, so that coaches can create an account from inside Claude. She finds that she can't submit the connector in the Claude Console. A colleague mentions that the Console organization has HIPAA readiness among its data settings.

That setting explains the block. The feature she is after is sign-up from your connector, in which a dialog box in Claude offers **Continue with Claude** to people who add a connector. When the Console organization has a data setting such as HIPAA readiness, zero data retention, or a customer-managed encryption key, the Console doesn't accept connector submissions. Her route is to contact Anthropic support.

The feature belongs to signing in with Claude, a Beta Service that might not be suitable for production use.